**Q: I thought `favicon` was how a published artifact gets its little tab icon. Looking at `Artifact` tool calls in the TypeScript Agent SDK, Claude never fills it in. Bug?**

That's expected: `favicon` is deprecated, so Claude leaves it out. The browser-tab icon comes from `icon`, which holds one short generic word such as `chart` or `map`.

```json
{ "file_path": "routes.html", "icon": "map" }
```

You'll see `icon` on the first publish of a page. On an update Claude omits it, and the artifact keeps the icon already stored for it. `Artifact` is the tool that publishes a local `.html` or `.md` file as a hosted page. Agent SDK sessions have it off by default, and a session authenticated with an API key can't meet the publishing requirements.